A boat-rental company works with Claude through AWS. Its developer wants each marina manager's booking-system login kept on the platform, and she is writing a short fact sheet for her team on availability, maturity and what happens to conversation history.

The feature she is describing is vaults, part of Claude Managed Agents, which register per-user credentials once for reference by ID at session creation. Vaults are in beta under the header `managed-agents-2026-04-01`. Three platforms offer them, each in beta: the Claude API, Claude Platform on AWS, and Claude Models on Google Cloud (Anthropic managed). Her AWS setup is covered if it is Claude Platform on AWS.

On data handling, the feature is not eligible for zero data retention (ZDR), with one exception: self-hosted Managed Agents under Legacy ZDR. Sessions are stateful resources, and their transcripts persist until she deletes them.